**Is there anything from Anthropic aimed at researchers who can't decide what to work on?**

Yes. Anthropic's GitHub repository anthropics/knowledge-work-plugins contains a bio-research plugin, and one of its skills is called scientific-problem-selection. The skill is a file of instructions for Claude, found at `bio-research/skills/scientific-problem-selection/SKILL.md`. Its description names four kinds of need: choosing a research problem, coming up with project ideas, troubleshooting a project that has stalled, and making strategic scientific decisions. The intended users are scientists. According to its README, the bio-research plugin as a whole is meant for early-stage life sciences R&D and can be used with Cowork or installed directly in Claude Code.